**Q: Can a Claude Code PreToolUse hook target only curl commands instead of every Bash call? And how do I confirm it's installed?**

Yes, with two levels of filtering. A PreToolUse hook fires before a tool call, and its `matcher` picks the tool to watch, such as `Bash`. An optional `if` field on the hook itself narrows that to a specific command:

```json
{
  "matcher": "Bash",
  "hooks": [
    {
      "type": "command",
      "if": "Bash(curl *)",
      "command": "${CLAUDE_PROJECT_DIR}/.claude/hooks/redact-secrets.sh",
      "args": []
    }
  ]
}
```

This object goes in the `PreToolUse` array under `hooks` in a settings file such as `.claude/settings.json`. To confirm the setup, run the `/hooks` command, which lets you check that the hook is registered.